**Edge case: a user toggles orchestration off, then back on, before typing anything. Does Claude get an exit notice?**

It doesn't. In Anthropic's Python orchestration mode example for the Claude API, `ModeAgent.set_mode` only updates flags, and any notice travels with the next user turn as a mid-conversation system message (a feature limited to supported models and platforms).

```python
def set_mode(self, mode_on: bool) -> None:
    if mode_on == self.mode_on:
        return
    if not mode_on:
        if self._mode_announced:
            self._exit_pending = True
    else:
        self._exit_pending = False
    self.mode_on = mode_on
```

Switching off marks an exit notice as pending, and switching back on before the next turn clears that mark. One more case is covered: if the mode was never announced to the model, turning it off queues no exit notice at all, because `_mode_announced` is still false.